**Q: My video tiles aren't the same shape as the incoming video. What choices does the Zoom Video SDK on Windows give me for fitting the picture into a window?**

The Windows rendering example in the Zoom plugin's Video SDK skill (anthropics/knowledge-work-plugins) describes four aspect ratio options. You pass one as the second argument of `subscribeWithView`, the canvas call that renders video into a window.

- `ZoomVideoSDKVideoAspect_Original` letterboxes or pillarboxes the picture, and its use is showing the full video.
- `ZoomVideoSDKVideoAspect_FullFilled` fills the window and may crop, giving full coverage.
- `ZoomVideoSDKVideoAspect_PanAndScan` applies a smart crop and is the balanced, recommended option.
- `ZoomVideoSDKVideoAspect_LetterBox` adds black bars to preserve the aspect.